An engineer syncing Claude users and groups into a company directory reused the code that pages through activity events. It looks for `last_id` to continue and never gets past the first batch.

The Compliance API uses a second scheme for these lists, page-token pagination. A response returns `next_page`, and the following request passes that value as `page`. The scheme covers:

- Organizations, projects, project attachments, users, roles, role permissions, groups, and group members, each with an endpoint-specific sort order.
- Local and remote sessions, sorted newest first.
- Session messages, sorted oldest first by default.

The `after_id` and `before_id` cursors belong to activities, chats, and chat messages. Files sit outside both schemes: they do not paginate and are retrieved individually by ID. The directory sync needs a loop built on `page` and `next_page`.